A chargeback report that splits Claude API spending by workspace can contain amounts with no workspace ID attached. The default workspace is represented this way and gets no ID string in the results. In the legacy Usage and Cost API, which serves Claude Console organizations, both usage and costs that belong to the default workspace carry `null` in the `workspace_id` field.